**What a repository still controls under a managed sandboxing policy**

Two things from a repository's `.claude` settings survive when an organization has Claude Code v2.1.285 or later ignore repository entries that loosen Bash sandboxing (managed `sandbox.enabled` set to `true`, with `sandbox.network.allowManagedDomainsOnly` on or `sandbox.allowUnsandboxedCommands` off). The first is the repository's deny entries. The second is its choice about auto-allow, the mode that approves most sandboxed Bash commands without prompting. An administrator who wants to decide that mode centrally adds `autoAllowBashIfSandboxed` to the managed policy; `false` keeps sandboxed commands under permission rules and the permission mode.

```json
{
  "sandbox": { "autoAllowBashIfSandboxed": false }
}
```